The MCP connector, a beta Messages API feature for remote Model Context Protocol servers, does not cause a tool call for every mention of a connected service. A supported model such as `claude-opus-5-6` answers general knowledge questions about the service directly. With a Notion server attached, "how do Notion databases work?" gets a direct reply, whereas "what's in my Projects database?" triggers the tool.